# Reference card: fixed and changing parts of an orchestration-mode request

No API parameter turns on an orchestration mode. The term means a session-level switch, built by the developer, that makes parallel subagents the default for substantive work. In Anthropic's Python example for the Claude API (`MODEL = "claude-opus-5-6"`, `EFFORT = "xhigh"`), the main loop sends this request in either state:

```python
with client.messages.stream(
    model=self.model,
    max_tokens=64000,
    system=SYSTEM_PROMPT,  # static for the whole session
    output_config={"effort": EFFORT},
    tools=[WORKFLOW_TOOL, BASH_TOOL],
    messages=self.messages,
    timeout=REQUEST_TIMEOUT_SECONDS,
) as stream:
    response = stream.get_final_message()
```

| Part | When the mode is switched |
|---|---|
| `system` | Identical text from the first request to the last |
| `output_config` effort | Unchanged; set at the top level, with no beta header |
| `tools` | The same two tools, on or off |
| `max_tokens`, `timeout` | 64000 tokens and 600 seconds throughout |
| `messages` | Gains a `{"role": "system", "content": ...}` entry |

The last row carries the whole switch. Because the top-level prompt is never edited and mode changes travel as mid-conversation system messages, the cached prefix stays intact when the mode flips. Support for these messages depends on the model and platform.

Three texts can appear in such an entry:

- **`MODE_ENTER`** is the full explanation. `ModeAgent(model, mode_on=True)` begins active, so this text comes right after the opening user turn.
- **`MODE_REFRESH`** is a one-line reminder and the only text repeated during an uninterrupted stretch. It is due once `TURNS_BETWEEN_REFRESHERS` user turns have passed since the previous reminder.
- **`MODE_EXIT`** tells the model that the mode has ended.

`BASH_TOOL` executes model-written commands on the local machine with no sandbox.